**A user asks for a nested session and Claude can't start it**

In Code in Claude Desktop on third-party (3P), a user's request doesn't get around an administrator's block on nested sessions, the separate sessions that Claude starts for a task. Nor can Claude start one from within a nested session once the block is in place. The restriction comes from `disabledBuiltinTools`, the configuration key that removes tools, when it contains these two names:

```text
mcp__ccd_session__start_session
mcp__ccd_session__hand_off_to_session
```